# Troubleshooting Claude Managed Agents in production

**A budgeted session stopped partway through its task.**
Its list cost may have reached the cap. The session then pauses with its work intact, and the `session.budget_reached` webhook fires one time, carrying the session id. Subscribe to that event so a supervisor process can look up the session and either raise the budget, which lets it continue, or leave it paused.

**My webhook endpoint returns 401.**
In the Claude Cookbook's reference FastAPI handler (April 8, 2026, Python), a 401 means the signature check failed:

```python
import hashlib, hmac

def verify(body: bytes, sig: str) -> bool:
    expected = hmac.new(WEBHOOK_SECRET.encode(), body, hashlib.sha256).hexdigest()
    return hmac.compare_digest(expected, sig)
```

Confirm that `body` is the raw request body, that `WEBHOOK_SECRET` is the `whsec_...` signing secret, and that `sig` comes from the `x-anthropic-signature` header. After verification, the handler takes the session id from `event["resource_id"]` and routes on `event["event_type"]`.

**A running session's next turn was refused, and new sessions from the same agent will not start.**
Check whether the workspace's `allowed_inference_geos` list was narrowed. An agent can pin the geography of its model requests with `inference_geo`. That pin is validated at agent save, at session creation and again on each turn. Once its value drops off the allowlist, sessions in flight get no exemption. The behavior is deliberate, because it makes the pin dependable as a residency control.

**A long-running session's inference geography changed, though nobody edited the agent.**
The agent probably has no `inference_geo`. Unpinned requests resolve to the workspace's `default_inference_geo` when they are served, so editing that default reaches live sessions too.